**Q: I just got Pro and I've been exhausted lately. How do I get Claude on my iPhone to look at my sleep data, and can it tell me what's wrong with me?**

Start by asking. In the Claude iOS app, type a question such as "Show me my sleep patterns over the past two weeks" or "How have my runs been trending this month?" Claude requests access to your Apple Health data if you haven't granted it, and you pick your preferred option in the permission prompt. Claude then analyzes the data and provides insights, often with charts.

It can't give you a medical answer, though. Claude is not a medical device and cannot provide medical guidance, so always consult a licensed professional. Health features are in beta, on Pro, Max and Ultra plans, for users in the US only.